**Ten kinds of reasons to keep someone out of a trial**

Fifteen to thirty numbered exclusions, sorted into ten lettered groups, make up the list Claude drafts. Prior therapy, intervention contraindications and other comorbidities get 3-5 items each. Active infections, cardiovascular conditions and concurrent medications get 2-3 each. Other malignancies, lab or functional problems and logistical reasons get 1-2 each, and pregnancy or nursing gets a single item. This allocation defines Section 5.2, Exclusion Criteria, in Step 2 of the clinical-trial-protocol skill, which Anthropic publishes in its GitHub repository anthropics/healthcare.